**A colleague told me the MeetGeek MCP Server is just a way to pull transcripts. Is that all it covers?**

No, full transcripts are only one of the core MeetGeek features that the MeetGeek MCP Server exposes. Its Claude marketplace listing also names meeting management, detailed metadata, summaries, highlights, insights, team-level views and recording uploads. The last item means the server can send recordings in as well as retrieve meeting content. According to the listing, exposing these features allows teams to automate post-meeting workflows and to extend MeetGeek's value beyond its native interface. MeetGeek.ai, the underlying product, is an AI-powered meeting assistant.